`cache_control` markers control prompt caching on the Claude API by setting cache breakpoints, and their placement is a design task. Four things guide it: the prefix-match invariant, under which caching depends on a matching request prefix; classifying inputs by how stable they are; established breakpoint patterns; and known anti-patterns to avoid. For agent loops, a robust pattern is one explicit breakpoint on the static prefix plus top-level automatic caching for the tail. Improvised markers skip this analysis and should be avoided.